# Decision Guide: Single Task, Scheduled Task or Project in Claude Cowork

Claude Cowork, available on paid Claude plans (Pro, Max, Ultra, Team and Enterprise), applies Claude Code's agentic architecture to non-coding knowledge work and needs no terminal. The right way to set up work in it depends on how often the work recurs and what context it needs.

**You have one outcome that takes many steps.** Start a single Cowork task. Describe the result, such as a set of organized files or a research synthesis, and leave. Claude executes the steps rather than waiting for one prompt after another.

**The same job comes back regularly.** Create a scheduled task, which is a saved task that Claude runs either on demand or automatically on a cadence you pick. Scheduled tasks run in the cloud, so none of your devices has to be online when they run.

**Several tasks belong to the same effort.** Use a project. A Cowork project is a persistent workspace that groups related tasks and has its own files, links, context, instructions and memory.

**You want Claude to build on earlier chats.** In cloud sessions, memory is shared between Cowork and chat in both directions. Claude begins a task from what it already remembers from your chats, and whatever comes up during the task carries back to chat.

**You want one task to start without that background.** Open the "+" menu and turn "Memory" off before you send the first message. The setting is fixed when the task starts, so it cannot be changed partway through.